# Self-test: server tools inside a Message Batch

These questions cover the Message Batches API, which processes Claude Messages requests asynchronously. Cover each answer and try the question first.

**1. A batch request needs code execution and an MCP connector. Is that allowed?**

Yes. Every server tool works in batch requests: web search, web fetch, code execution, MCP connectors, advisor, and tool search.

**2. Does a batch use a different mechanism to run those tools?**

No. Server tools run in a server-side agentic loop, and the batch worker runs the same loop that the synchronous Messages API runs.

**3. Which can go through more loop iterations in one turn, a synchronous request or a batch request?**

The batch request can. It has no open connection to maintain, so its loop can run more iterations in a turn before returning `stop_reason: "pause_turn"`.

**4. True or false: batch results never carry `pause_turn`.**

False. The extra iterations do not remove that stop reason. When a batch result has it, the turn did not complete.

**5. How do you finish a paused turn?**

Send a follow-up request that contains the paused assistant content, exactly as the `pause_turn` continuation pattern shows. You choose whether that follow-up goes into a batch or is sent synchronously.

**6. What changes when the request enabled Resumable Messages?**

Resumable Messages is in beta. For such a request, continue the `pause_turn` result in a later batch, and send the resumption token together with the paused content. Do it promptly, because the token can expire soon after the batch ends.